**No keys in the constructor: Go and Java clients for Claude on Bedrock**

Neither the Go nor the Java client shown here lists an access key, yet both authenticate to Claude on Amazon Bedrock's `bedrock-runtime` endpoint. Credentials come from AWS's default credential provider chain. On the Java side, the object responsible is the backend returned by `BedrockBackend.fromEnv()`. On the Go side, it is the client option `bedrock.WithLoadDefaultConfig`, which takes a context.

```java
import com.anthropic.bedrock.backends.BedrockBackend;
import com.anthropic.client.AnthropicClient;
import com.anthropic.client.okhttp.AnthropicOkHttpClient;

AnthropicClient client = AnthropicOkHttpClient.builder()
    .backend(BedrockBackend.fromEnv())
    .build();
```

```go
import (
	"context"

	"github.com/anthropics/anthropic-sdk-go"
	"github.com/anthropics/anthropic-sdk-go/bedrock"
)
// ...
	client := anthropic.NewClient(bedrock.WithLoadDefaultConfig(context.Background()))
```